**Three data controls, defined with their limits**

These reference entries cover controls that come up alongside Enterprise Frontier Safeguards (EFS), Anthropic's beta Zero Data Retention offering in which encrypted prompts and responses are written to customer-owned storage.

**Anthropic Human Review.** A setting that determines whether people at Anthropic can look at what automated safety monitoring finds. For a workspace on Anthropic-managed storage with the setting on, a small, specialized Anthropic team can review those findings. EFS workspaces never have it on.

**Access Transparency.** A record of Anthropic personnel accessing your data.
- *Coverage:* only what the feature covers is recorded. On Claude Platform (the Claude API, set up in the Claude Console), there are no entries for data held in customer-owned storage.
- *Activation:* on Claude Platform on AWS, it is switched on for individual workspaces, one by one.

**Customer-managed encryption key (CMEK).** An encryption key that your organization manages.
- *Where it lives:* use AWS KMS for EFS on Claude Platform on AWS, and Google Cloud KMS for EFS on Claude Models on Google Cloud (Anthropic managed).
- *Cost of attaching:* some features turn off, and the step can't be undone. Check which features are affected beforehand.
- *Loss of the key:* on Claude Platform, revoking or disabling a key that has already taken effect leads to failed requests for the workspace. The failure may be delayed, since calls can keep working for up to an hour.